Tomás, a product manager, drafts specs in a browser at the office, uses Claude Desktop on a home laptop, and sometimes opens Claude Code in a terminal. He expects to repeat his Claude setup on every machine.

With Claude plugins he doesn't have to. A plugin packages skills, connectors, and sub-agents, and it can be added and used in chat on the web, in the Chat tab of Claude Desktop, and in Claude Cowork. Anything Tomás adds on the web or in Claude Desktop is saved to his account, not to the computer, so it follows him to chat, Cowork, and Claude Code. For the terminal, he must sign in to Claude Code with the same Claude account, on v2.1.273 or later. Plugins don't sync if Claude Code uses an API key or runs on a cloud provider such as Amazon Bedrock.